Local mode in Anthropic's archived riv2025-long-horizon-coding-agent-demo runs the coding agent on a developer's own machine. It has no GitHub integration and no AgentCore, and it runs the Claude SDK directly. A developer installs the Python dependencies and then starts the agent with either a make target or the script itself:

```bash
pip install -r requirements.txt

make launch-local PROJECT_NAME=canopy

# Or run directly
python claude_code.py --project canopy
```